**Troubleshooting: Cowork's virtual machine on Windows (Claude Desktop for Claude for Government)**

Cowork, the agentic workspace in Claude Desktop, and Advanced file analysis in Chat both rely on a virtual machine that the app manages on the device.

**Symptom: users report an "Additional setup needed" card.**
The device lacks the **Virtual Machine Platform** Windows feature. Users who have Cowork or Advanced file analysis in Chat get this card, and selecting **Enable** prompts Windows to launch PowerShell with administrator rights. Standard users cannot approve that prompt, so an administrator has to enable the feature and restart the device.

**Symptom: Windows security policy blocks the Cowork workspace.**
Check whether your baseline manages **Log on as a service** through Group Policy or MDM. If it does, add the built-in `NT VIRTUAL MACHINE\Virtual Machines` group (SID `S-1-5-83-0`) to that right, and confirm that the group is not listed in **Deny log on as a service**.

**Symptom: the virtual machine still does not start.**
One possible cause is a storage policy that touches `%LOCALAPPDATA%\Claude-3p`. Both NTFS compression and Encrypting File System (EFS) policies can prevent startup, so exclude that folder from them.

**When the fix will take a while.**
A tenant administrator or organization owner can set **Claude Desktop home** to **Chat only** under Product availability for the affected users. On a current version of the app, this stops the card from appearing, and the app neither downloads nor starts the virtual machine. Chat remains available without Advanced file analysis, and Code sessions carry on unchanged. The setting applies on every computer the user signs in on. Reset it after the devices are fixed.